Every morning a cron job at a podcast-editing company lists the contents of a Cloud Storage bucket and emails the differences. The company sells Claude features to studios through Enterprise Frontier Safeguards (EFS) on Google Cloud, a beta (Preview, in Google's terms) that keeps retained prompts and responses in the company's own bucket. The script exists so that nobody overlooks a Safety Case to review or a Safety Notice.

Pub/Sub notifications are the intended mechanism for this. Enable the service in the bucket's project, then create one notification for each of the two prefixes:

```bash
gcloud services enable pubsub.googleapis.com --project=BUCKET_PROJECT_ID

gcloud storage buckets notifications create gs://YOUR_BUCKET \
  --topic=efs-cases --event-types=OBJECT_FINALIZE \
  --object-prefix=review-cases/ --project=BUCKET_PROJECT_ID

gcloud storage buckets notifications create gs://YOUR_BUCKET \
  --topic=efs-cases --event-types=OBJECT_FINALIZE \
  --object-prefix=review-notices/ --project=BUCKET_PROJECT_ID
```

Every EFS bucket needs this setup, so a company with separate `us` and `eu` buckets runs the notification commands on both.